**Q: Reviewing a colleague's metrics code: it records "first visible output" when a Claude API tool call begins, though no human sees anything. Should I flag that?**

Leave it, because the code is right. Time to first visible output measures the wait until the first output that a person or the application can use arrives. Two events qualify: the first text, and the start of a tool call. "Visible" therefore includes output whose consumer is your application.

What you should flag is a timer that stops on a thinking token. That event marks time to first token (TTFT). When the model thinks first, the first visible output comes only once the thinking is done.